A mobile developer asks Claude Code to run a packaging script with the sandbox turned on. The sandbox, which limits what Claude's shell commands can touch, blocks the script. Claude then tries the same command again outside the sandbox, and the developer wants to know what allowed that.

The behavior comes from the Claude Code setting `sandbox.allowUnsandboxedCommands`. It is a Boolean whose default is `true`, so it applies even when no settings file mentions it. While it is `true`, Claude can retry a command outside the sandbox by using the `dangerouslyDisableSandbox` parameter, for example after the sandbox has blocked that command. Whether the developer sees a prompt for such a retry depends on the permission mode and permission rules. Written out explicitly, the default looks like this:

```json
{
  "sandbox": {
    "enabled": true,
    "allowUnsandboxedCommands": true
  }
}
```